# What a Claude Code session is attached to

A Claude Code session is one conversation, and three things surround it: a transcript, a directory, and a git branch. They behave differently, so it helps to take them one at a time.

**The transcript is a local file.** While you work, Claude Code writes each message, each tool use, and each result to a plaintext JSONL file under `~/.claude/projects/`. Rewinding, resuming, and forking all rely on this saved conversation. In addition to the transcript, Claude Code snapshots the files that Claude edits.

**The branch determines which files Claude sees.** Claude looks at the files of the branch that is currently checked out. Switch branches mid-session and the visible files become those of the new branch. The conversation history is unaffected, so a discussion that began on one branch continues on the other.

**The directory is what the session is tied to.** This fact is the basis for parallel work. Git worktrees create separate directories for individual branches, and because sessions follow directories, you can run Claude sessions side by side, each in its own worktree.

Consider someone who needs to work on `feature-a` and `feature-b` on the same afternoon. Switching branches in one directory gives a single conversation whose files change underneath it. Creating a worktree for each branch gives two directories, and so two sessions that can run at once, each seeing its own branch's files and each holding its own conversation.